# Lab exercise: break a customer-billed request one piece at a time

**Feature:** linked billing on the Claude API. It is in beta, so endpoints, parameters and behavior can change.

Linked billing lets an app charge a request to a customer's Claude organization, which is linked to one of the app's user profiles. This lab starts from a working request that authenticates as the app's operator service account, the service account that operates its OAuth app. The request has three parts to tamper with:

- `billing_policy`, with `bill_to: "user_profile"`
- the beta header `user-profiles-billing-2026-10-01`
- the header `anthropic-user-profile-id`, holding the customer's user profile ID

Change one thing per step, predict the response, and restore the request before continuing.

**Step 1. Delete the beta header.** The result is `400 invalid_request_error` with no error code. Any request that sends `billing_policy` needs that header, so add it back.

**Step 2. Put an invalid value in a `billing_policy` field, or drop a required field.** The same codeless `400` comes back until `billing_policy` is corrected.

**Step 3. Delete `anthropic-user-profile-id`.** This refusal has a code: 400 `user_profile_required`.

**Step 4. Keep the header but mangle the ID.** A malformed ID gets `400 invalid_request_error` with no code, and so does a well-formed ID that isn't one of your organization's user profiles. Sending the customer's user profile ID repairs both.

**Step 5. Authenticate with the customer's access token and repeat step 3.** `user_profile_required` no longer applies, because a request made with that token can omit the header.

**Step 6. Still on the token, name a different customer's profile, then try `bill_to: "self"`.** Each attempt returns a codeless `400 invalid_request_error`. A token request may name only its own customer's profile, and anything you pay for goes out as the operator service account.